# How to trace admin role changes on a parent organization

A parent organization has a roster of users who hold admin roles on it. The Claude Compliance API records changes to that roster, and three activity types from `GET /v1/compliance/activities` are useful for following grants, changes and losses.

**Step 1: request the types.**

```http
GET /v1/compliance/activities?activity_types[]=parent_organization_member_updated&activity_types[]=parent_organization_member_removed&activity_types[]=parent_organization_centralized_management_unenrolled
```

Keep paging until `has_more` is `false`, because a page can hold fewer than `limit` activities while more remain.

**Step 2: handle grants and changes.** A `parent_organization_member_updated` activity means that an admin role on the parent was granted or changed for a user. Its `action` distinguishes `added` (the user was newly given the role) from `role_changed` (a role already held was changed), and may also be `unspecified`.

**Step 3: handle removals.** A `parent_organization_member_removed` activity means that `user_id` lost an admin role on the parent named by `parent_organization_id`.

**Step 4: read `role` according to the type.** On an update it is the role the user now holds. On a removal it is the role the user held at the time of removal.

**Step 5: watch for unenrollment.** When a parent organization is unenrolled from centralized management, `parent_organization_centralized_management_unenrolled` is recorded. Its `members` array lists those whose parent-organization roles were revoked at that point. The array is optional, so code must allow for its absence.

```python
for a in activities:
    t, parent = a.get("type"), a["parent_organization_id"]
    if t == "parent_organization_member_updated":
        print(parent, a["user_id"], a["action"], "now holds", a["role"])
    elif t == "parent_organization_member_removed":
        print(parent, a["user_id"], "lost", a["role"])
    elif t == "parent_organization_centralized_management_unenrolled":
        print(parent, "unenrolled; revoked:", a.get("members", []))
```